An interior decorator plans each project as a branching diagram and likes to keep fabric photos and supplier quotes with it. He asks whether an assistant can deal with pictures and files too, and whether the two are treated alike.

The MindMeister MCP server, which links a MindMeister workspace to an authorized AI assistant and is listed as a plugin in the Claude marketplace, has separate tool groups for attachments and images:

```
mm_attachments_upload
mm_attachments_list
mm_attachments_delete

mm_images_upload
mm_images_list
mm_images_update
mm_images_delete
```

Both groups can upload, list and delete. The difference is that images have a fourth tool, `mm_images_update`, while the attachment group has three tools and none named for updating. The decorator's fabric photos correspond to the image tools, and his supplier quotes correspond to the attachment tools.